A property-management app changes its credentials when a contractor leaves. The usual routine is to generate a new value on Monday and deploy it with Thursday's release, with both values valid in between.

That routine breaks for the signing secret of an organization webhook endpoint, which your receiver uses to verify events that Anthropic sends about your organization (beta on the Claude API). This Admin API request replaces the secret:

```http
POST /v1/organizations/webhooks/{webhook_endpoint_id}/regenerate_signing_secret
anthropic-beta: webhooks-2026-10-07
```

The old secret stops working at once, with no overlap. Every delivery from that point is signed with the new secret, and this includes retries of earlier events. Take the new `signing_secret` from the response, store it securely, and update the receiver right away instead of waiting for Thursday.